On Tuesday, an account manager named Sofia exported deals from HubSpot to a CSV file, uploaded it to Claude and got a report. By Friday three more deals had closed, and the report was behind. Asking Claude to refresh it from the same upload would change nothing, because CSV files uploaded to Claude are static snapshots of the moment of export.

Connectors in Claude.ai solve this. A connector gives Claude access to current data from a user's tools, so the numbers come from the CRM as it stands when the request is made.

Sofia enables the HubSpot connector in Settings > Capabilities. Whenever she needs an update, she asks Claude to pull the latest Q4 data from HubSpot and generate the report again. Claude builds it from the latest numbers, and she doesn't re-export any files.